**Three layers of the self-documenting command template**

The self-documenting command template in the plugin-dev plugin's command-development skill arranges a Claude Code slash command file in three layers. YAML frontmatter comes first. An HTML comment block (`<!-- ... -->`) follows and holds the documentation. The command implementation comes last: it carries the prompt content, explains what will happen, guides the user through steps and provides clear output. The template sketches that final layer with placeholders:

```markdown
# Command Implementation

[Command prompt content here...]

[Explain what will happen...]

[Guide user through steps...]

[Provide clear output...]
```